Picking the right authorization server file for an MCP tunnel in Claude Enterprise takes two questions. Does the new issuer, built on the route's tunnel hostname, include a path? A path like `/realms/example` is appended to the well-known location, giving `/.well-known/oauth-authorization-server/realms/example`. If there is no path, what does the server publish? Use `/.well-known/openid-configuration` when that's the only document available, and `/.well-known/oauth-authorization-server` otherwise. The chosen file receives the split metadata edits, which point Claude at tunnel hostnames.